`disabled` and `budget_tokens` are both rejected as thinking settings by Claude Opus 5.5, Claude Opus 5.6 and Claude Sonnet 5.6. A Claude API request to any of these three models that uses either one fails with a 400 error. Adaptive thinking is the single accepted setting there, whether it is stated as in this TypeScript call or obtained by omitting `thinking`.

```typescript
import Anthropic from "@anthropic-ai/sdk";

const client = new Anthropic();

const stream = client.messages.stream({
  model: "claude-opus-5-6",
  max_tokens: 64000,
  thinking: { type: "adaptive" },
  messages: [{ role: "user", content: "Review this chess opening" }],
});
```